# How to handle a Connector Request with the beta Claude API

A Connector Request is an organization's record that members have asked for a directory connector. The beta Claude API addresses each request by the connector's `directory_connector_id`, and four steps take an administrator from the queue to a decision.

**1. Review the queue.** List Connector Requests returns the organization's requests with the most recently requested first.

```
GET /v1/organizations/connector_requests
```

**2. Open one request.** Get Connector Request retrieves the organization's request for a single directory connector.

```
GET /v1/organizations/connector_requests/{directory_connector_id}
```

**3. See who asked.** List Connector Request Requesters returns the members who asked for that connector, newest first. The list holds one entry per request.

```
GET /v1/organizations/connector_requests/{directory_connector_id}/requesters
```

**4. Approve or deny.** Both decisions are `POST` calls, and both apply to every member waiting on the connector.

```
POST /v1/organizations/connector_requests/{directory_connector_id}/approve
POST /v1/organizations/connector_requests/{directory_connector_id}/deny
```

Approval does two things: it enables the directory connector for the organization, and it approves all the waiting members. Denial turns all the waiting members down. When the denial is sent with `block`, the connector is blocked as well, which means that members can no longer ask for it.

Because each decision covers everyone who is waiting, step 3 is useful for seeing which members asked before the call in step 4 is made.